**`cma-server`, `lb`, and the server chart: the servers-only start**

`cma-server` is the one Docker Compose service started after a self-hosted Claude Managed Agents backup has been restored up to, but not including, the "Start the old server" step. Add `lb`, the load balancer, if you use `docker-compose.scale.yml`. The Kubernetes equivalent is `helm upgrade` on the server chart. Leave the sandbox chart alone for now, since upgrading it starts sandboxes. Under autoscaling, the usual `helm upgrade` doesn't start stopped servers, and a separate two-step procedure does. Should `helm upgrade` fail although the servers are ready, fix that before continuing.